`start` is a skill in the bio-research plugin, which is kept in Anthropic's GitHub repository anthropics/knowledge-work-plugins. Its job is to set up a researcher's bio-research environment and explore the available tools. The skill's description names three situations for using it: getting oriented with the plugin for the first time, checking which literature, drug-discovery or visualization MCP servers (the plugin's data source and tool connections) are connected, and surveying the analysis skills before a new project begins.